Anthropic's Verification Portal, at https://portal.anthropic.com, receives the applications that end customers (a Claude Platform vendor's customers) file for zero data retention (ZDR) on Covered Models. An applicant reaches it from an enrollment link that the vendor sent. Inside the portal, the applicant opens **Programs** and completes the Enterprise Frontier Safeguards application. That form is the right one even when ZDR is the only thing the customer needs.